**I keep seeing a Zoom plugin mentioned for Claude. What is it, and does it have anything for troubleshooting chat integrations?**

The Zoom plugin is a partner-built Claude plugin in the anthropics/knowledge-work-plugins GitHub repository, meant for planning, building and debugging Zoom integrations. Among its skills is one called team-chat, and that skill includes an error-codes reference at `partner-built/zoom-plugin/skills/team-chat/references/error-codes.md`.

The reference, titled "Error Codes (Common Patterns)", sorts common failures into three groups. Auth errors cover the `Invalid access token` message. Webhook errors cover the case where no events are received. Message rendering issues cover a card that does not render. Under each symptom the reference lists the common causes to check.